# Decision Guide: When Something Is Missing in a payroll-prep Run

Payroll inputs are often incomplete. The payroll-prep skill in Anthropic's small-business plugin, published in the anthropics/knowledge-work-plugins repository, tells Claude what to do in each of these cases.

**Has the owner stated an overtime rule?**
If so, Claude uses it. If not, Claude falls back on the plain weekly-overtime default and names the rule it applied. The skill explains that these rules differ by state and by how a business classifies people, and that an error underpays someone.

**Does a shift lack a clock-out?**
Its hours are unknown and are reported that way. An assumed time is never inserted.

**Is cash data available?**
With it, Claude says whether the run clears. Without it, Claude states plainly that the data is unavailable and does not imply the run is fine.

**Did payroll move from the prior period with no explanation yet?**
Claude compares the run with the prior period and explains any move over 10%.

**Is a payroll system connected?**
When neither Gusto nor QuickBooks Payroll is connected, Claude produces a validated run sheet for manual entry. A run sheet lays out each person's hours, gross pay and flags, then the totals for the run.

**Is Gusto connected but blocked?**
Blockers are conditions Gusto reports as standing in the way of a payroll, such as "bank account not connected via Plaid". If they prevent staging through the connection, the deliverable becomes the validated run sheet together with a blocker list written in plain English. The skill tells Claude to say so without treating that result as a failure.